**Starting a repository on request, with a dollar cap**

A repository's first configuration for Claude's pull request fixes pairs a start-on-request mode with a spending cap entered in US dollars. Both are reached through the **Edit** button next to the repository on the Claude Ship page at claude.ai. The mode is the **Manual (@claude steward)** option of the **Steward** setting, and the amount is typed in after clicking **Change** next to **Steward spend cap**. Completing the two turns on PR Steward for that repository during initial setup.